Async tools on the Claude Messages API are eligible for zero data retention (ZDR), with restrictions that apply to Covered Models. The feature lets an application answer a slow tool call with a running result and send the outcome later. When no message thread is used, it adds no storage of its own. The API reads a call's state only from the conversation, and the application keeps track of which calls are running. Message threads are a different case, because they aren't ZDR eligible.